"Customer name, vehicle, reported fault, then the workshop procedures": that is the order in which a garage's repair-estimate tool builds its prompt for the Claude API. The procedures never change, yet every estimate is slow to start.

Prompt caching on the Claude API saves time by skipping the reprocessing of a prefix, the opening stretch of the prompt that stays the same between calls. The rule for arranging a prompt is static content first, then whatever varies. Here the workshop procedures move to the top, and the customer, vehicle and fault follow them, so the long unchanging part becomes the prefix that later calls can read from the cache.

Reordering is a change to the prompt itself, not only a setting. Before shipping it, the developer runs the tool's eval, its set of test cases with graded results, to check that the estimates are still as good.